**The ownership boundary in a Claude rollout**

The ownership boundary is the central discipline of rolling out Claude across an organization. For each workflow, it records which steps admins own, which steps belong to champions (the enthusiastic adopters who build for their teams), and which steps Claude runs on its own. The line is not fixed at launch. It moves on evidence: Claude's share of a workflow widens where the output proves reliable, and a person takes a step back where errors appear.